**Q: I'm new to the litigation-legal plugin in claude-for-legal. I assumed the element templates were only for the plaintiff's claims, and that affirmative defenses just get a note somewhere. Is that how it works?**

No. The element templates of the claim-chart skill in Anthropic's claude-for-legal repository give affirmative defenses full treatment. They state that defenses have their own elements, and that the party raising a defense generally must prove them. The instruction is to map a defense the same way as a cause of action: list its elements, match evidence to them, and produce a gap list. The library includes baseline elements for a selection of defenses, such as statute of limitations, laches, waiver, release and failure to mitigate damages.